**I've combined PDFs plenty of ways over the years. Which tools does the research-agent demo's PDF skill actually prefer for joining files and breaking them apart?**

The quick reference table of the `pdf` skill in the research-agent demo of anthropics/claude-agent-sdk-demos names pypdf as the best tool for both jobs. Merging is done by adding pages to a writer with `writer.add_page(page)`, and splitting is described as one page per file. For merging on the command line, the table picks qpdf, shown as `qpdf --empty --pages ...`. The skill's full form of that command is:

```bash
qpdf --empty --pages file1.pdf file2.pdf -- merged.pdf
```